Reviewing a teammate's pull request, Inés sees a dashboard product's name written into Claude's triage instructions. The teammate also mentions having told Claude a new routing rule in chat.

Anthropic's On-Call Kit (anthropics/oncall-kit) treats both as problems. A skill, the markdown file telling Claude how to do one job, should not name a specific tool. If one in a fork does, that's a bug, and the binding belongs in `STACK.md`, which maps capabilities to connected tools.

The routing rule should not rest on channel memory, the facts Claude retains between conversations in a channel. That memory is convenient, but nobody reviews it. Anything load-bearing, such as criteria, routing and lessons, lives in git, where it gets reviewed, and files always outrank channel memory. Inés asks for the tool name to move to `STACK.md` and the rule to go into `ONCALL.md` by pull request.